**Simplest setup seems to be one container holding the desktop, my Node script and my API key, reused across runs. Is that isolated enough?**

No, that setup needs two changes. For the Anthropic TypeScript SDK's beta computer toolset (`computer_toolset_20260801`), run the desktop in one container or VM per session rather than reusing it, and keep the model loop, the toolset and the API key outside it. The toolset here means your `BetaAbstractComputerToolset20260801` subclass instance.

The container or VM should also have no credentials and no host mounts, and its egress should reach only the hosts the task needs. The reason is that screen content steers the model: a page, document or message can try to make it type into the wrong window or trigger consequential actions. Put this isolation in place before using anything but a throwaway machine.